**Which EFS feature answers which question**

Can this customer's traffic use a bucket held by the platform or by the customer? On Claude Platform, the Enterprise Frontier Safeguards (EFS) feature to read is `storage`. An encryption key held by either party maps to `cmek`. A workspace where Anthropic Human Review is turned off maps to `human_review_exemption`, and models that normally require data retention map to `data_retention_exemption`. Each of the four reports `active` or `inactive`, and a platform offering EFS finds them together on the customer's retrieved user profile, in `programs.efs.features`.